**Comparison: Pratham's assessment problems and what the Claude-powered system offers**

Pratham, an education nonprofit from India, built the Anytime Testing Machine (ATM) to automate practice exams and feedback. A Claude customer case study describes both the difficulties it faced and the later results.

| Area | The problem | With the Claude-powered ATM |
|---|---|---|
| Measurement | There was no structured way to measure accuracy against curriculum standards, and grading could be inconsistent. | According to AI Lead Sravana Chandra, Pratham set up an LLM-as-a-judge framework that benchmarks model evaluations against in-house golden datasets, which subject matter experts validated by hand. |
| What a student receives | A grade or wrong answer without explanation, which can be discouraging. | A concrete account of the missed concept and a clear direction for what to study next. |

The measurement gap appeared after the ATM had already seen real use. Through the Second Chance program it had reached over 4,000 learners across six Indian states and auto-graded roughly 8,000 assessments, yet it remained challenging to scale.

Second Chance shows why grading capacity mattered. It prepares young women who left school, and who have no trained subject-matter instructors, for India's 10th-grade board exam, a credential that many jobs require. Nishant Baghel, Pratham's Director of Technology Innovations, said these women could not practice the exam often enough because too few people were available to grade their answers.

The ATM also generates the practice questions. On that task the case study reports 90% accuracy in aligning questions to Bloom's Taxonomy, the educational framework that spans basic factual recall through complex, higher-order reasoning.